Suppose HTML dashboards keep appearing in cross-functional threads where a simpler format would do. A Claude Enterprise admin does not have to remove the capability to curb the token use: Claude can be told to ask the user for confirmation before producing one. The same mechanism can steer people toward internal wikis and usage guidelines, and can remind Claude and its users of the default model and the workflows that call for another. All of this is written in organization instructions, the admin's standing guidance for conversations across the org.